### `"parentSettingsBehavior": "merge"`

Setting `parentSettingsBehavior` to `"merge"` in Claude Code managed settings makes Claude Code apply the settings supplied by an embedding host process, such as the Agent SDK or an IDE extension, beneath the admin tier. They go through a filter that keeps restrictive keys. The host's permission allow rules and sandbox allowlists also pass unless the administrator sets the `allowManaged*Only` locks.

```json
{
  "parentSettingsBehavior": "merge"
}
```

The value is meant for a host that has its own restrictions to give the sessions it launches, for example Claude Desktop delivering a gateway's egress allowlist.